# Comparison: traditional deal teams and OffDeal's Archie agent

Archie is the general-purpose agent that the investment bank OffDeal built on the Claude Agent SDK. Anthropic's case study of the firm sets two of Archie's outputs beside traditional practice: the buyer list, which names potential acquirers for a company being sold, and the branded presentation deck.

| Output | Traditional team | With Archie |
|---|---|---|
| Buyer list, time | More than a week for a team of analysts | Up to 4 hours of autonomous work |
| Buyer list, cost | Upward of $12,000 | Roughly $200 in compute |
| Deck, time | 30 to 40 hours of research, production and review cycles | About an hour |

During a buyer sourcing run, the agent covers 10 sourcing methods, cross-references its findings and refines the search recursively. CEO Ori Eldarov claimed a difference in coverage as well as cost: a programmatic sweep of every permutation of sector, geography and acquisition history turns up buyers that people would be unlikely to find with any amount of time or budget.

The decks come from a skill, OffDeal's word for a self-contained set of instructions, that a banker built without engineering help. The banker taught Claude the firm's fonts, margins, indentation and 20 different slide templates. "We've created hundreds of decks since then," Eldarov said.

At the level of the whole firm, the case study reports 5 to 8 concurrent deals per banker and 2 to 3 meetings with new potential clients per banker each day, backed by AI-generated prep and materials. OffDeal's first year ended with 8 closed deals and $91M in total transaction value, handled by two bankers.